`superpass-passport` is a component of the Superpass plugin in the Claude marketplace. It answers where the chip is in a passport or ID card and how to hold an iPhone to read it, and its answers draw on Superpass's research. The component's description also states when it applies: it says to use it when the person asks where the chip is in their passport or ID card.